**Briefing: Claude for higher education and the people it covers**

Claude for higher education is Anthropic's plan for universities and colleges. It is comprehensive and university-wide, covering an institution's students, faculty, and staff. Institutions that are interested are directed to contact Anthropic's Education team. Anthropic names three areas where it says Claude helps a campus: advancing research, supporting teaching and learning, and running operations and student support systems more effectively.

Anthropic's higher education page describes the plan through three roles.

*Faculty.* According to Anthropic, instructors can build richer course materials faster with Claude, and the work begins from the instructor's own expertise "rather than a blank page." The tasks it lists are drafting syllabi, designing assignments that require original thinking, and working out before class where students are likely to get stuck.

*Researchers.* Anthropic says Claude can work through a body of literature spanning hundreds of papers. It also says Claude can refine a methodology section or interpret a dataset.

*Administrators.* The administrative work that Anthropic mentions includes drafting policy, drafting onboarding communications, reviewing transcripts, and building budgets. Anthropic adds that institutions can deploy Claude across departments with the security and compliance controls they need. One of its sample prompts shows this kind of request: "Create a budget narrative explaining why we need three new positions in the data science department. Audience is the provost's office."

These three roles line up with the three areas of help: faculty with teaching and learning, researchers with research, and administrators with operations.